**Dumping Zoom meeting video to a raw file**

Collecting a stream of Zoom Windows Meeting SDK frames into one raw file takes a binary stream opened in append mode and three writes per `YUVRawDataI420` frame. Brightness (Y) goes first with `ySize` bytes, where `ySize` is width times height. The U and V color planes follow in that order, each a quarter of `ySize`. The Zoom plugin's raw video capture guide names the file `output.yuv` and the function `SaveToRawYUVFile`.

```cpp
std::ofstream file("output.yuv", std::ios::binary | std::ios::app);
size_t ySize = data->GetStreamWidth() * data->GetStreamHeight();
size_t uvSize = ySize / 4;
file.write(data->GetYBuffer(), ySize);
file.write(data->GetUBuffer(), uvSize);
file.write(data->GetVBuffer(), uvSize);
```